Maren teaches high school physics and has a folder of half-finished Python scripts on her laptop that she would like to turn into one small grading tool. She can describe what she wants, but typing shell commands and juggling files by hand slows her down, and she wonders whether Claude could work directly on her own computer.

Desktop Commander, an extension listed on the Claude marketplace, is meant for this. It gives Claude access to the files and the terminal on the user's local machine, so Maren can build, explore and automate by describing tasks in natural language. To get it, she opens the Desktop Commander page on claude.com's marketplace and uses the "Add to Claude" button.